The Pitch Agent plugin's pitch-deck skill, in Anthropic's anthropics/financial-services GitHub repository, has formatting standards that adapt to each PowerPoint template but keep five principles constant regardless of template. Text must be readable against its background. Tables must be actual table objects. Content should fill the available space appropriately. Formatting should be consistent across parallel elements. Charts and images should be properly sized.